**Q: I ran the web import on my new laptop first, and now my zip import is showing a list of projects. How do I avoid getting two of everything?**

Click **Merge into existing**. Claude Desktop shows that dialog after you click **Import as my own**, when the Claude for Government Web import already brought some of the zip file's projects to the computer. Merging gives you each project once. Your answer covers every project listed, so it's a single choice for the whole list.

Differences are kept. Where a file or the instructions differ between the two versions, the zip file's version goes in a `From the imported file` folder inside the project's folder.